A 1024-dimensional Voyage AI embedding that comes back as a list of only 128 integers is bit-packed: each 8-bit integer holds eight quantized single-bit values, so the list length is one eighth of the true dimension. This format results from setting the `output_dtype` parameter to a binary type on a model that supports it. Unsigned `uint8` integers correspond to `ubinary`, and signed `int8` integers correspond to `binary`.